A jewelry seller needs a clean product photo for her shop listing. Sometimes she can wait at the terminal for it; other times she has to start the job and collect it later.

Image jobs in the QuickDesign CLI (`@quickdesign/cli`) are asynchronous. `quickdesign image generate --prompt … [--model] [--wait] [-o path]` starts one, `--wait` polls until it finishes, and `-o` saves the output to disk:

```bash
quickdesign image generate \
  --prompt "studio photo of a silver bracelet on white background" \
  --model nano-banana-2 --wait -o ./bracelet.jpg
```

For a job started earlier, she uses its request ID. `image status <requestId>` checks once. `image wait <requestId> [--timeout] [-o path]` resumes polling and can download the result. `image result <requestId> [-o path]` fetches a finished job's result. `image history [--limit]` lists her past jobs, and `image models` lists the available image models.